**`billing_policy` in PHP: stable or beta? First version?**

It was introduced as beta. The Anthropic PHP SDK (anthropic-sdk-php) added beta support for the `billing_policy` request parameter in version 1.10.0 on 2026-11-17. Several billing-related errors came in the same release: `contract_spend_limit_reached` on messages, `user_profile_billing_not_authorized`, and a group of error codes for linked billing refusals. Version 1.10.0 also added webhook events for external key failure and recovery. To send `billing_policy` from PHP or to handle those errors and events, use 1.10.0 or a later version of the library.